It is late afternoon, and Tomasz has finished a change to a shipment-tracking script. He edited a few functions and rewrote how the script reacts when a network call fails. He wants a sensible check before he commits.

For this moment, the README of Anthropic's PR Review Toolkit plugin (`pr-review-toolkit`) recommends two of its review agents. The first is code-reviewer, which covers general quality. The second, silent-failure-hunter, is conditional: the README recommends it before a commit if error handling was changed. Tomasz changed error handling, so both apply. The README's example requests for these agents include:

```
"Review this code before I commit"
"Check for silent failures"
```

Had he left the error handling untouched, the pre-commit recommendation would be code-reviewer alone.